# Three mistakes when mapping Claude Tag sessions to Slack conversations

The Compliance API's remote session list, `GET /v1/compliance/apps/sessions/remote`, attaches a `slack` object to Claude Tag sessions, the ones whose `product_surface` is `claude_tag`. Code that groups sessions by conversation tends to go wrong in three ways.

**Mistake 1: keying on `thread_id` alone.** A thread's ID is the `ts` of its first message, for example `1700000000.000100`; Slack and the Activity Feed call it `thread_ts`. It is unique only within `channel_id`, and it is null when the conversation is an entire channel or direct message. A sound key uses both fields, as this Python function does:

```python
def conversation_key(session):
    slack = session["slack"]
    if slack is None:
        return None  # unknown, not "no Slack conversation"
    return (slack["channel_id"], slack["thread_id"])
```

`channel_id` holds either a channel identifier such as `C0456EFGH` or a direct message identifier such as `D0789JKLM`.

**Mistake 2: treating the object as the place where the session began.** It follows an order of preference. First comes the thread, channel or direct message that the session currently serves, with null standing in while that is a thread that has no first message yet. Next comes the most recent thread it served, and last the whole channel it was created for. Once a session stops serving a whole direct message, that direct message is not named.

**Mistake 3: caching it and waiting for `updated_at` to signal a change.** While the session exists, `slack` may take a new value or become null, and this by itself leaves `updated_at` where it was. The messages endpoint is no help for refreshing it, because `slack` is always null there.